A project coordinator at a construction firm has calls scattered across several video tools: the architects prefer Zoom, the client uses Microsoft Teams, and internal check-ins happen on Google Meet. He wants to know what Claude would actually see of all these calls, and whether it must wait for a meeting to end.

The Fireflies connector for Claude brings in a user's Fireflies meetings from Zoom, Google Meet, Microsoft Teams and more. For those meetings Claude gets full transcripts with speakers and timestamps, so it can tell who said what and when. It also gets AI summaries, action items, soundbites and meeting analytics. Meetings still in progress are included as well, so the coordinator does not have to wait for a call to finish before asking Claude about it.